A backend developer named Tunde is building an internal dashboard of his company's Claude throughput caps. He sketched one row per model, then got confused when the data included rows that weren't about models at all.

His data comes from `GET /v1/organizations/rate_limits`, the List Organization Rate Limits endpoint in the Claude API's beta organization API, and it is organized by rate-limit group. A group is either a model family or an API-surface category, for example the Message Batches API or the web search tool. Every entry in the response stands for exactly one group and carries the set of limiter values that apply to it.

Tunde should therefore draw one row per group. A model-family row can list its model names from the entry's `models` field, while a web search or batch row has no models and shows only the values in `limits`.